Mid-conversation system messages (`role: "system"` entries in the Messages API `messages` array) carry operator authority. On models that support them, such as Claude Opus 5.6 and Claude Sonnet 5.6, Claude treats system content as operator instructions and follows it. They are therefore the wrong place for untrusted text from outside the conversation, including raw tool output, retrieved documents, and web content, because that text would gain operator-level authority. Keep such data in `tool_result` blocks and continue applying mitigations for jailbreaks and prompt injections.